**Q: We want to run the merchant agent from Anthropic's commerce-agents repo against our own store. How much of the `merchant_agent` package do we have to write ourselves?**

Two pieces are yours. A deployment implements `MerchantBackend`, the interface defined in `backend.py`, and constructs a `MerchantAgentConfig`, the settings class defined in `config.py`. The rest of the `merchant_agent` package, which sits in `merchant-agent/core` of anthropics/commerce-agents, is consumed as is.

The repository's `docs/backends.md` is the reference for two backend questions: listings with variants, and what to return for a figure the platform cannot supply. The repository's README also says that business rules, authorization and compliance are the deployment's responsibility, and that every merchant write is staged until a person approves it.